Business questions asked in plain English can be answered from governed data held in Snowflake, a capability that Snowflake's Claude Marketplace listing calls natural language analytics. Each response, by the listing's account, is grounded in Snowflake's semantic layer. The product that takes these questions and returns the answers is Snowflake CoWork, which Claude powers.